**Worked example: a gateway manifest for the Claude Office add-in**

An admin deploys the Claude Office add-in for Excel, Word and PowerPoint through an LLM gateway, using the build script behind `/claude-for-msft-365-install:manifest` in the claude-for-msft-365-install plugin.

```bash
node "${CLAUDE_PLUGIN_ROOT}/scripts/build-manifest.mjs" office manifest.xml \
  gateway_url=https://llm-gateway.your-org.example \
  gateway_token=<value> \
  inference_headers='{"x-application-id":"app123"}' \
  auto_connect=0 \
  disabled_features='skills.authoring,thumbs,permission_mode.accept_all_edits' \
  available_models='[{"id":"claude-opus-4-8","label":"Opus 4.8"},"claude-sonnet-5"]'
```

The `inference_headers` line adds `x-application-id` to every request sent to `gateway_url`, giving the gateway an accounting or cost-allocation tag without a header-injecting proxy. A direct cloud connection would ignore the key, since it works only with a gateway.

With `auto_connect=0`, users first see the connection form, prefilled and one click from done. Without it, users whose provider fields are all set would skip the form and start in chat.

The `disabled_features` list locks three features. `skills.authoring` blocks creating, editing and uploading skills, which covers the create/update tools, `/skillify`, `.skill` upload and drag-drop, and the skill editing UI, while admin-provisioned skills continue to run. `thumbs` removes thumbs up / down feedback and its follow-up prompt. `permission_mode.accept_all_edits` keeps users in "Ask before edits": "Accept all edits" and "Skip all permissions" can't be enabled, users already in either are moved back, and "Always allow" choices for connectors (MCP servers) are untouched.

For `available_models`, which sets the model picker's contents, the admin chose the JSON format because picker labels matter here. It accepts an array of ids and/or `{id, label}` objects. If labels did not matter, the comma-separated form `available_models='claude-opus-4-8,claude-sonnet-5'` would list the same two models.